**When Claude in Chrome calls run unreviewed in Code sessions**

Navigating, typing, and running a script through Claude in Chrome stay subject to the Auto mode safety classifier in Code sessions of Claude Desktop on 3P. If the classifier can't run, the user gets a question from Claude Code. Bypass permissions mode drops the review for Claude in Chrome calls from Claude Desktop 20.24353.0 onward, while on older versions it has that effect only once the built-in safety check has ended. Naming a Claude in Chrome tool in a `permissions.allow` rule in Claude Code managed settings isn't enough to stop the review.